The policy-monitor skill in Anthropic's claude-for-legal repository tells Claude not to update `Last policy sweep` or `gaps_found` automatically. Claude is to present the sweep results and wait for the human to acknowledge them, for example with "sweep acknowledged" or "results reviewed". Only then are these lines written to the ai-governance-legal CLAUDE.md config:

```
Last policy sweep: [date of acknowledgment]
gaps_found: [N]
```

N is the number of REQUIRED plus ADVISABLE gaps found in that sweep. An earlier stamp would let an unreviewed sweep silently roll forward and suppress the next sweep's attention to the same gaps.